Photos, seller-by-seller prices, ratings and a brief summary can appear inside a Claude conversation in the form of product cards. A user only has to ask for an item or for a gift idea, and a single search returns real products laid out this way. These in-chat cards come from the Shopping by Supraise plugin, which searches major US retailers.